`McpEvents` and `ReadNotifications` are Claude Code tools that deal with events from MCP servers. `McpEvents` lists the events that connected MCP servers offer and subscribes to one of them. `ReadNotifications` reads MCP events, and it also reads the notifications queued for a cloud session or a Remote Control session.